`prefix_mismatch_behavior`, found at `thinking.block_binding.prefix_mismatch_behavior`, can tell the Claude API to drop thinking that screenshot pruning invalidated in a computer use history on a model with preserved thinking. Send the `thinking-binding-controls-2026-08-01` beta header along with this setting:

```json
{
  "thinking": {
    "type": "adaptive",
    "block_binding": {
      "prefix_mismatch_behavior": "drop_block"
    }
  }
}
```

Both belong on the first pruned request and on every later one. `"drop_block"` doesn't work when `thinking.type` is `"disabled"` or `"between_tools"`. With either of those, on a model that accepts it, the application removes every `thinking` and `redacted_thinking` block after the earliest pruned screenshot.